The `system` field on a thread's `agent` shows the system prompt that a dynamic workflow wrote for an agent it defined. This applies in Claude Managed Agents (beta), where a thread is one agent's context-isolated event stream within a session, and a dynamic workflow is the plan an agent writes for a workflow run. The field reveals the workflow's wording only for agents that the workflow itself defined.